More than 350 hedge fund clients around the world rely on one Morgan Stanley business to keep their books and records, calculate the value of their funds, and serve their investors. Its assets under administration came to nearly $1 trillion, as Anthropic reported on December 18, 2026. This back-office operator, which works with Claude, is Morgan Stanley Fund Services, abbreviated MSFS.